`data_complete: false` on a pulse day record in the claude-for-manufacturing plugin marks the day as a gap in the trend, never as a zero. The flag is false when the planning, production output and downtime exports do not each cover the whole production day. According to the contract, a reader that plots such a day as a low day has turned "we could not see it" into "it was bad." The plugin's `absent-is-not-zero.md` exists to stop that failure.